A 400 error partway through paging a sorted Claude Managed Agents (beta) list can come from switching the sort direction between requests. The cursor passed in the `page` query parameter records the direction used by the request that issued it, so it can't be reused with the opposite one. Ascending is written `asc` and descending `desc`. The query parameter that holds this direction, available on the endpoints that support sorting, is `order`.